An organization's workloads may get their identities from different places. A bare-metal host running SPIRE Agent holds a SPIFFE identity, a service application is registered in Okta, and pods in a self-managed Kubernetes cluster without SPIRE carry projected service account tokens. All three can be federated to the Claude API. For SPIFFE, the condition is an implementation that emits OIDC-compatible JWT-SVIDs, signed tokens that identify the workload. The common mechanism across the three is Workload Identity Federation (WIF).